**Enforcement in code for async tools**

Enforcement in application code is the main safeguard for risky steps when Claude uses async tools on the Messages API. Async tools let an application answer a slow call with `status: "running"` and deliver the outcome later. When a deploy, refund or payment requires an approval or a check beforehand, the function that performs the step must test for it. How Claude interprets a tool result is never a dependable barrier for such a step.